An administrator at a travel company wants to bar one Claude integration from the terminal before lunch, without writing a program. He is stuck on what JSON to send.

No JSON is needed. The Set Connector Request Block endpoint of the Claude API is a POST with an empty body, and the connector is named in the path:

```bash
curl https://api.anthropic.com/v1/organizations/connector_request_blocks/$DIRECTORY_CONNECTOR_ID \
    -X POST \
    -H 'Content-Length: 0' \
    -H 'anthropic-version: 2026-10-21' \
    -H 'anthropic-beta: ce-connectors-2026-09-16' \
    -H "Authorization: Bearer $ANTHROPIC_API_KEY"
```

`$DIRECTORY_CONNECTOR_ID` holds the ID of the connector's directory listing, prefixed `mcpd_`. `$ANTHROPIC_API_KEY` holds an Admin API key with the `write:connector_requests` scope. Leaving out the `anthropic-beta` header produces a `404`. The call blocks the connector for the organization and denies every member waiting on it. The Connectors API is in beta for Claude Enterprise organizations only, apart from those with HIPAA readiness enabled.